# How to Manage a Workspace and Its Rate Limits with the Claude API

The Claude API's Organization endpoints cover a workspace from creation to archiving, and they include its rate limits. A workspace is addressed in paths by its `workspace_id`.

**1. See which workspaces exist.** Call List Workspaces:

```
GET /v1/organizations/workspaces
```

**2. Create a new one.** Create Workspace uses the same path with a different method:

```
POST /v1/organizations/workspaces
```

**3. Retrieve or change it.** Get Workspace and Update Workspace share the path of the individual workspace. Use `GET` to read it and `POST` to update it:

```
GET  /v1/organizations/workspaces/{workspace_id}
POST /v1/organizations/workspaces/{workspace_id}
```

**4. Read its rate limits.** List Workspace Rate Limits lists the rate limits of that workspace:

```
GET /v1/organizations/workspaces/{workspace_id}/rate_limits
```

**5. Set or clear overrides.** Set Workspace Rate Limits works on one rate-limit group in the workspace, and its path ends in a `rate_limit_id`. Despite the word "Set" in its name, this endpoint both sets rate-limit overrides and clears them:

```
POST /v1/organizations/workspaces/{workspace_id}/rate_limits/{rate_limit_id}
```

**6. Archive the workspace.** Archive Workspace is a `POST` request to the workspace's path with `/archive` appended:

```
POST /v1/organizations/workspaces/{workspace_id}/archive
```

Four of these requests use `POST`, so the path determines the result. The bare `workspaces` path creates a workspace, the path ending in `{workspace_id}` updates one, the path ending in `{rate_limit_id}` changes overrides, and the path ending in `/archive` archives the workspace.